# The Zoom Video SDK Command Channel: What It Is and Where It Stops

Participants in a Zoom Video SDK session sometimes need to exchange data that belongs to the application itself. The command channel is the mechanism for this: it enables custom data exchange between participants within the same session. The Zoom plugin in Anthropic's knowledge-work-plugins GitHub repository, kept under `partner-built/zoom-plugin`, documents the channel for browsers in a Video SDK Web example named `command-channel.md`. That example supplies complete working code for custom command messaging between participants on Web.

Four use cases are named in the example. Application-specific signaling is the first. Session transfer and waiting room coordination form the second. Real-time collaboration data is the third, and custom control messages are the fourth.

The channel is session-scoped. A command travels only among participants of the session in which it was sent, and the channel does not span different sessions.

The example also lists the channel's limits:

| Limit | Value |
|---|---|
| Max message rate | 60 messages/second |
| Max message size | ~1KB recommended |
| Reliability | Best effort (not guaranteed) |
| Scope | Same session only |

Two of these entries deserve a careful reading. The size figure of about 1KB is a recommendation, while the rate of 60 messages per second is stated as the maximum. Reliability is best effort, meaning that delivery of any single command is not guaranteed.

One further property concerns timing. Commands are not persisted, so a participant who joins the session late will not receive the commands that were sent before they arrived.